**New to Claude Tag. If I want a write-up of a Slack discussion, where do I ask, and where does the result show up?**

Ask in the place where the discussion lives. Post a Slack message that mentions `@Claude` in the thread or channel you want turned into something, and name the artifact you need (a document, page, chart, or file for the team to use). For example:

```text
@Claude turn this thread into a one-page decision doc: what we decided, the options we rejected, and why.
```

Claude reads the discussion and posts its progress in that thread as it works. The draft lands in the same thread, so the request, the progress updates, and the result all sit together.